**Thoroughness of a step versus amount of ground covered**

A code-review agent on Claude Fable 5.1 can be tuned along two separate axes. One is how hard it reasons about the file in front of it; the other is how much total work it takes on before wrapping up the loop. Changing one axis does not substitute for changing the other, and they work together. Depth is the job of the effort parameter. Breadth is the job of the task budget, the advisory `task_budget` setting in the Claude Messages API beta `task-budgets-2026-03-13`.